**Q: New user here. I filled in a problem report in the Claude Code VS Code extension and submitted it. Did anyone receive it, or do I still have to forward it somewhere?**

That depends on how you were connected. If you were signed in to Anthropic on a first-party connection, meaning not through a third-party provider, Claude Code sent the report to Anthropic when you submitted it, and there is nothing to forward. This behavior requires Claude Code v2.1.229 or later. On a third-party provider, or without Anthropic credentials, the submission sends nothing, and the report dialog would have told you that before you started writing.